At a logistics company, the IT administrator sees that a value affecting Claude in Slack traces back to an individual channel, and she needs to know which one. She manages the setup with the Anthropic Terraform provider, currently a public beta, and reads the connected workspace through the `anthropic_beta_claude_tag_slack_workspace` data source.

Its `sources` block records the settings level behind each value. Under `sources.guest_policy` (what Claude does while a Slack guest is in a channel) and under `sources.instructions` (the levels contributing instruction text), the level called `slack_channel` holds exactly one read-only string. That string is `slack_channel_id`, the channel's identifier, and it starts with `slch_`.

For the guest rule the path is `sources.guest_policy.slack_channel.slack_channel_id`. She should expect an `slch_` value there, which is a different form from Slack's own channel identifiers that start with `C` or `G`, such as `C0456EFGH`.